# Field guide: reading anomalies in an Access Transparency log

When a verifier for the Access Transparency transparency log (beta) compares API responses with what it saved, each discrepancy has a defined outcome. A checkpoint is a signed commitment to the log's tree size and Merkle root hash, and an event's index is its `transparency_log_leaf_index`.

| Observation | Outcome |
| --- | --- |
| Line one of a checkpoint differs by any byte from the origin derived from your organization UUID | Reject it before checking signatures or anything else |
| New tree size is below the saved size | Fail |
| Sizes are equal | Pass only if the root hashes match |
| New size is larger | Pass only if the RFC 9162 consistency proof verifies from the saved size and root to the new ones |
| One rebuilt leaf for a new event reaches the root through the audit path | The event verifies |
| No rebuilt leaf reaches the root | The served event is not the one the log committed |
| An inclusion proof arrives with a different checkpoint | Check its origin and signatures, then link it by consistency proof before relying on it |
| A verified event returns with another index or other leaf bytes | Fail |
| An event has lost its index | Fail |
| An event newly appears without an index while you are enrolled | Fail |
| An event has no index on the very first run | Pre-log history |

Inclusion applies to every new Access Transparency event on the Activity Feed: rebuild and hash each candidate leaf, fetch the inclusion proof, and walk from the event's index upward.

A clean result has a limit. If a run re-reads only recent events, it says nothing new about older ones. Verify your retained copies again to cover those.